**`fromResource` or `fromString`? I see both on `FileParam` in Anthropic's PHP SDK and can't tell when each applies.**

Pick based on where the data lives. Both methods of `Anthropic\Core\FileParam` build the `file:` argument for a Claude Files API upload.

```php
use Anthropic\Core\FileParam;

// An opened file
$a = $client->files->upload(
    file: FileParam::fromResource(fopen('upload_me.txt', 'r'), contentType: 'text/plain'),
);

// Content already in memory
$b = $client->files->upload(
    file: FileParam::fromString($content, 'name.txt', contentType: 'text/plain'),
);
```

`fromResource` wraps a handle from `fopen()`, and the wrapping is necessary because a raw handle passed to `file:` is a `TypeError`. `fromString` takes the content first and the file name second. These calls use `$client->files` with no beta header, available in SDK 0.43.0 or later.